Scribe MCP, a Claude marketplace listing, lets Claude do three things once it is connected: search Scribe guides and documents, explore mapped workflows, and review ranked automation opportunities. The listing gives two uses for these abilities. One is helping the user decide what to automate next, and the other is giving agents grounded context.